To show that your organization's Access Transparency log still holds everything an earlier checkpoint covered, see how its Merkle tree size changed since you last saved one. Growth calls for an RFC 9162 consistency proof, checked from the stored size and root hash to the current pair. No change in size calls for identical root hashes. Shrinkage ends the run in failure. This three-way comparison is the append-only step in verifying the beta transparency log that Anthropic serves through the Compliance API.